**`project_tag_value`: the answer to an add-value request**

A `project_tag_value` object comes back when the beta Admin API adds a value to a Claude Enterprise project tag key's list. It shows the value as it currently stands, through `project_tag_key_id`, `value`, `created_at` and `archived_at`. Sending the request again does no harm, since a value that is already listed is returned without change.

```json
{
  "type": "project_tag_value",
  "project_tag_key_id": "tkey_011CApj74oBi3YEPAowfXi4W",
  "value": "CC-4410",
  "created_at": "2026-12-01T17:15:42Z",
  "archived_at": null
}
```